Mira trades crypto on weekends and already uses Claude for other reading and planning. She wonders whether there is a single add-on that would bring coin prices, what the big traders are doing, headlines and her own holdings into the same place.

The Claude marketplace lists a plugin called OKX-Global-ATK-Simple that covers those four areas. Its tagline reads "Crypto markets, smart money, news and portfolio data". The markets part covers data such as prices and order books, smart money refers to signals from top traders, news covers articles and X posts, and portfolio data is the user's own account on the OKX exchange.

To get it, Mira opens the listing at claude.com/marketplace/plugins/okx-global-atk-simple and uses the "Add to Claude" link, which opens in a new tab.